**Why accepting the BAA is not enough for local Claude Code and Cowork sessions**

A Claude Enterprise organization can have HIPAA compliance activated and Anthropic's Business Associate Agreement (BAA) accepted, and still lack coverage for Claude Code and Claude Cowork in local mode, meaning sessions running on a member's own computer. One more action by the Primary Owner is needed, and it must be taken for both products. That action is applying the HIPAA configuration to Claude Code (local mode) and Claude Cowork (local mode).